**Which languages get the Claude tool runner?**

*Our backend is split across Go, C# and one Rust service. A colleague told me that the tool runner exists only for Python and TypeScript. True?*

Your colleague's list is too short. The tool runner, the SDK helper that calls Claude, executes your tools and returns their results until Claude stops asking for tools, ships in seven SDKs: Python, TypeScript, Java, Go, Ruby, PHP and C#. It is in beta in all seven. Your Go and C# services can use it. Rust is the exception, so the Rust service needs the manual agentic loop, in which your own code calls the API, runs the requested tools, sends back the results and repeats.